**Should this failure be retried?**

The error handler in a real estate listing generator retries every failed request, on the guess that Claude stumbled while writing. Since the developer added slow photo-processing jobs that report back later, some requests fail the same way each time.

Those jobs use async tools on the Claude Messages API, where a tool call can first be reported as running and deliver its output later. Async tool errors such as `a request with a running or late result needs an entry for the wait tool` and `must leave the wait tool available after its last message` are 400 `invalid_request_error` responses. The API returns them before it calls Claude, so the problem lies in the request and not in anything the model wrote. The handler should log the message so that the developer can correct `tools` or `messages`.